# Forum answer: "Claude Opus 5 is supported, so why does Bedrock reject my effort change?"

**Question.** My requests add an empty `system` message with `output_config.effort` to change effort mid-conversation. This works with Claude Opus 5 on the Claude API. On Amazon Bedrock I get a 400 with `Extra inputs are not permitted`.

**Answer.** Support for per-message effort depends on the pairing of model and platform. The beta as a whole covers Claude Fable 5.2 and 5.1, Claude Mythos 5.2 and 5.1, Claude Opus 5.6, 5.5 and 5, Claude Sonnet 5.6 and 5.5, and Claude Haiku 5.5. It is offered on the Claude API, Amazon Bedrock, Amazon Bedrock (`bedrock-runtime`), Claude Platform on AWS, Microsoft Foundry, and Claude Models on Google Cloud in both Anthropic managed and Google managed versions. A given platform may carry only part of the model list.

The two Bedrock lists omit Claude Opus 5:

| Platform | Models with per-message effort (beta) |
| --- | --- |
| Amazon Bedrock | Claude Fable 5.1, Claude Mythos 5.1, Claude Opus 5.5 |
| Amazon Bedrock (`bedrock-runtime`) | Claude Fable 5.2, Claude Mythos 5.2, Claude Fable 5.1, Claude Opus 5.6, Claude Opus 5.5, Claude Sonnet 5.6 |

Your error is the expected one. On Amazon Bedrock, Claude Opus 5 and unsupported models such as Claude Fable 5 answer with `Extra inputs are not permitted`. Outside Bedrock, an unsupported model such as Claude Fable 5 is more explicit: `output_config.effort requires a model that supports per-turn effort; this model does not`.

Claude Opus 5.5 appears in both Bedrock lists, and Claude Platform on AWS does list Claude Opus 5. Whichever you choose, send the beta value `mid-conversation-output-config-2026-07-01`; with InvokeModel it goes in the body's `anthropic_beta` array.